On `client.beta().organization().workspaces().service_accounts()`, the Anthropic Rust SDK's beta methods `retrieve`, `update` and `remove` address a single service account inside a workspace. Their shared path is `/v1/organizations/workspaces/{workspace_id}/service_accounts/{service_account_id}`. `retrieve(ServiceAccountRetrieveParams)` uses `GET` and `update(ServiceAccountUpdateParams)` uses `POST`; awaiting either returns `BetaServiceAccountWorkspaceMember`. `remove(ServiceAccountRemoveParams)` uses `DELETE` and returns `ServiceAccountRemoveResponse`.

```rust
// params: ServiceAccountUpdateParams -> BetaServiceAccountWorkspaceMember
client.beta().organization().workspaces().service_accounts().update(params).await
```